**Estimating the work to upgrade a radio playlist robot**

A community radio station has Claude load the weekly schedule into its broadcast software by operating the screen. The volunteer who maintains it wants a task list before moving to Claude Sonnet 5.6, which returns a 400 error for every computer use tool version before `computer_toolset_20260801`.

The move to that toolset has three steps:

1. Swap the old computer use tool for `computer_toolset_20260801`, and delete the old tool's beta header.
2. Rework the request and the agent loop, the code that carries out Claude's actions. With the toolset, one turn can contain several actions.
3. Drop the `fine-grained-tool-streaming-2025-05-14` beta header if it is sent, because it returns a 400 error alongside the toolset. Set `eager_input_streaming: true` on each user-defined tool that needs it instead.